Before writing any application code, a freelance developer named Ines wants to confirm from her terminal that her new API key gets an answer from Claude. A single curl call to the Claude Messages API does it. She posts JSON to `https://api.anthropic.com/v1/messages`:

```bash
curl https://api.anthropic.com/v1/messages \
    -H 'Content-Type: application/json' \
    -H 'anthropic-version: 2026-10-21' \
    -H "Authorization: Bearer $ANTHROPIC_API_KEY" \
    --max-time 600 \
    -d '{
          "max_tokens": 1024,
          "messages": [{"content": "Hello, world", "role": "user"}],
          "model": "claude-opus-5-5",
          "stream": false,
          "system": [{"text": "Today'\''s date is 2024-06-01.", "type": "text"}],
          "thinking": {"type": "adaptive"}
        }'
```

Three headers go with it: the content type, the API version `2026-10-21`, and the key as a Bearer token in `Authorization`. The curl option `--max-time 600` is also set. In the body, `model` selects `claude-opus-5-5`, `max_tokens` is the most tokens to generate before stopping, `messages` holds one `user` turn, `system` is an array with one text block, and `thinking` has the type `adaptive`.